An AWS access key, secret key and session token can authenticate the request that hides a finished dream, the memory-reorganizing job of Anthropic's research-preview Dreams API. curl signs the call through `--aws-sigv4` and `--user`, while the session token and workspace ID travel as headers.

```bash
curl https://aws-external-anthropic.$AWS_REGION.api.aws/v1/dreams/$DREAM_ID/archive \
    -X POST \
    -H 'anthropic-version: 2026-10-21' \
    -H 'anthropic-beta: dreaming-2026-04-21' \
    --aws-sigv4 "aws:amz:$AWS_REGION:aws-external-anthropic" \
    --user "$AWS_ACCESS_KEY_ID:$AWS_SECRET_ACCESS_KEY" \
    -H "x-amz-security-token: $AWS_SESSION_TOKEN" \
    -H "anthropic-workspace-id: $ANTHROPIC_AWS_WORKSPACE_ID"
```

That is the form Archive a Dream takes on Claude Platform on AWS, and its effect can't be undone.